Claude for PowerPoint is the presentation part of Claude for Microsoft 365, Anthropic's product that puts Claude inside Excel, PowerPoint, Word, and Outlook. Anthropic lists three things it does. It builds slides in the user's own template, it edits what the user has selected, and it generates native charts and diagrams.